**Username** and **User ID** are the two values entered when a Keycloak user is linked to an agent of a self-hosted Claude Managed Agents deployment. The administrator opens the user's **Identity provider links** tab and links the identity provider that represents the deployment. **Username** gets the agent ID. **User ID** gets the `sub` of the agent's workload authorization grants, a longer string that begins with the `wimse` form of the deployment's issuer URL and ends with the agent ID.